**Q: Am I right that a trade idea in Anthropic's morning-note skill has to say how it could fail?**

You are. The template of the morning-note skill in anthropics/financial-services gives each trade idea a risk line stating what would make the idea wrong. Above that line, the idea is marked long or short with the company name, followed by a 1-2 sentence thesis and a catalyst.

```
**Trade Ideas** (if any)
- [Long/Short] [Company]: 1-2 sentence thesis + catalyst
- Risk: What would make this wrong
```

The section is included only when there are ideas. The repository's README says its agents do not make investment recommendations and that every output is staged for human sign-off.